**I'm building an internal tool that only my coworkers will log in to with Claude. Do I really have to wait for Anthropic to approve it?**

No, provided those coworkers are members of your Claude Console organization. A Sign in with Claude app (currently in beta) that is limited to your own organization's members goes live without a review. Open the app's **Settings** tab in the Claude Console, select your organization under **Who can link**, and save. The status then reads **Active**, and nobody outside the organization can sign in. If a later change to the app goes under review, members can keep signing in while it runs. Opening the app to other people later is the exception to watch: that can stop members from signing in until Anthropic approves it.